**Creating a tenant-level Compliance API key in Claude for Government**

A tenant-level Compliance API key reads audit events from every organization in a Claude for Government tenant. It is created in the tenant admin portal, which only tenant administrators can open:

1. Go to **Settings > Admin API keys**.
2. Under **This key can read**, select **Compliance activity feed**.
3. Enter a name and click **Create key**.
4. Copy the key before clicking **Done**.

Some portals show **Settings > Compliance API keys** instead. On that page, a new key needs only a name.